The constructor of `MeetingShareCtrlEventListener`, the share event listener in the Windows Meeting SDK example of the partner-built Zoom plugin (Anthropic's knowledge-work-plugins repository), accepts two optional callbacks. Both default to `nullptr`. `ShareStartedCallback` is an alias for `std::function<void(unsigned int)>` and receives the user ID. `ShareStoppedCallback` is an alias for `std::function<void()>` and takes no arguments.

```cpp
using ShareStartedCallback = std::function<void(unsigned int)>;
using ShareStoppedCallback = std::function<void()>;

MeetingShareCtrlEventListener(
    ShareStartedCallback onStarted = nullptr,
    ShareStoppedCallback onStopped = nullptr
);
```